Some values in instrument output come from running an algorithm or processing method over raw data, as happens in peak integration or cell classification. For conversion to the Allotrope Simple Model (ASM), the Bio-Research plugin's instrument-data-to-allotrope skill has a field classification guide that handles both the result and the settings behind it. The processing parameters are kept in `data-processing-document`, and the resulting value is placed in `processed-data-aggregate-document`.